`computer_toolset_20260801` is the toolset through which Claude Opus 5.6 supports computer use. Every earlier version, including `computer_20251124` and `computer_20250124`, returns a 400 error on this model. On the Claude API, the error message names the rejected type and begins with this text:

```text
'claude-opus-5-6' does not support tool types:
```